**When a task needs a repository the project lacks**

Repositories left off a Claude Code project (public beta on Pro, Max, Ultra, Team, and Enterprise plans) remain within reach. If a cloud thread, the cloud session Claude starts for a task, needs one, the thread can add it to itself mid-task. Two limits follow. The thread began without that repository's `CLAUDE.md`, because cloning came after the start, and later threads begin without the repository at all. You can recognize this case by the note in the thread stating that the repository was added to this thread only.